A 3D-printing service inherited an agent framework that inserts the remaining token count into each message sent to the model, and the team cannot change that component this quarter. During one very long session repairing model files, Claude Fable 5 offered to summarize its progress and continue in a fresh session.

That behavior is occasional, arises in very long sessions, and is most often set off by a visible countdown. Hiding the context-budget count is the first choice wherever possible. Since this harness must display it, the team adds a reassurance to the prompt:

```text
You have ample context remaining. Do not stop, summarize, or suggest a new session on account of context limits. Continue the work.
```

The wording names the reactions to rule out (stopping, summarizing, proposing a new session) and closes with an instruction to keep going. It helps Claude Fable 5 carry on with the repairs even though the number stays in view.